"Won't the extra line confuse the model?" asked Tomás during a review. His teammate wanted their database migration CLI to print a recommendation for their plugin, which is listed in an official marketplace, whenever Claude Code runs the tool. Tomás worried that the text would end up mixed into the results Claude reads.

With the `<claude-code-hint />` tag, that does not happen. Claude Code strips the tag line out of Bash and PowerShell tool output before the model sees that output. What the line produces instead is a one-time install prompt shown to the person using Claude Code.

The removal also covers tags with unsupported values. If `v`, the protocol version, or `type`, the hint kind, holds something Claude Code does not recognize, the line is still taken out of the output.